Holding outgoing Zoom API traffic to at most 10 requests per second can be done in the client itself, and the partner-built Zoom plugin for Claude shows how in its meeting-automation guide, part of anthropics/knowledge-work-plugins. The cap comes from the setting `minTime: 100`, paired in the example with `maxConcurrent: 5`. Both values are passed to the constructor `new Bottleneck(...)`, which comes from the JavaScript library `bottleneck`.

```javascript
// Implement rate limiting
const Bottleneck = require('bottleneck');

const limiter = new Bottleneck({
  minTime: 100,  // 10 requests per second max
  maxConcurrent: 5
});
```